**One $3 limit for every session a deployment launches**

Imagine wanting each agent session started by a deployment to carry a $3 ceiling. Claude Managed Agents (beta) supports this: give the deployment a budget, and it is applied to each session the deployment starts. It is the same session budget that a developer attaches to an individual session at creation, with the amount in US cents (`"300"` for $3).